**One of my customers has three overdue invoices, and one of them is way older than the rest. Am I right that invoice-chase sends a single email rather than three? And does the oldest invoice make it harsher?**

You're right about the single email. The consolidation rule in the invoice-chase skill of Anthropic's Small Business plugin combines a customer's multiple overdue invoices into one reminder. It lists each invoice with its number, amount and due date, then states the combined total. The oldest invoice does not set the tone. The skill uses the customer's score (`good-payer`, `occasionally-late` or `repeat-late`, based on payment history), not the most overdue invoice's score, so a customer scored `good-payer` still gets a Gentle email.